`screen-deal` is a slash command in the private-equity vertical plugin of Anthropic's GitHub repository anthropics/financial-services, titled Claude for Financial Services. Its job is to screen an inbound deal that arrives as a CIM (confidential information memorandum) or as a teaser, a shorter summary of the deal. The command is defined in the Markdown file `plugins/vertical-plugins/private-equity/commands/screen-deal.md`, whose front matter describes it in one line:

```
description: Screen an inbound deal (CIM or teaser)
```